**Coverage limits of the harness-integrity gate**

The harness-integrity gate, the hash check in the eval scaffold used by `/claude-api hillclimb` for Claude-powered apps, watches the runner, its lockfiles and the listed harness files. Three categories fall outside it: `node_modules/`, the versions of the interpreter or SDK, and any other file that is not listed in `harness_paths` within `_state.json`. Changes in those places do not alter the hash, so they do not cause the runner to exit 2.